An engineering manager wrote a page of team conventions for Claude and assumed they would work like locked settings. When Claude departs from one loosely worded rule, he files it as a bug.

Knowing how Claude Code handles CLAUDE.md, the markdown file of persistent instructions, explains the result. Its content arrives as a user message that follows the system prompt; it is not part of the system prompt itself. Claude reads the file and tries to follow it, but strict compliance isn't guaranteed, and vague or conflicting instructions are the most likely to slip. The manager can make the wording more specific. For an action that must be blocked whatever Claude decides, a PreToolUse hook is the mechanism to use, because CLAUDE.md is context and not enforced configuration.